An IT administrator already manages command-line settings for developers through a gateway. Several staff members prefer the desktop application, and he wants the same rules to follow them into its coding tab.

Claude Code 2.1.296 added what he needs: a `code` key in the Claude apps gateway's `managed.policies[]`. The key takes the same settings as `cli`, and those settings are also applied in Claude Desktop's Code tab. He can therefore reuse the settings he already knows from `cli` under `code`.

There is a second effect to plan for. When `code` sits beside `desktop`, it turns on Claude Desktop's gateway mode.

The same release helps with troubleshooting: when a Code tab session behind the gateway can't start, including on a machine not set up for the gateway's `code` settings, the reason shows as a reply.